**Will my identity provider work for Claude Code gateway sign-in?**

Three questions settle it for an OpenID Connect (OIDC) compliant provider. Is `/.well-known/openid-configuration` served, using HTTPS in production? Is the authorization-code flow supported? Does `email`, plus `groups` if you want them, arrive in the id_token? A provider that offers those claims from its userinfo endpoint instead still qualifies once you set `oidc.userinfo_fallback: true`. Passing all three makes it usable with the Claude apps gateway. PingFederate, Dex, Keycloak, Google Workspace, Microsoft Entra ID and Okta are examples, and others work too.